**Should new Sonnet 4.6 code set a thinking budget?**

*I've always passed `budget_tokens` and thought that was the standard way to get reasoning. I'm starting a project on Claude Sonnet 4.6 through the Claude API, maybe Claude Opus 4.6 later. Same approach?*

That habit is out of date for both. On the Claude API's Messages API, extended thinking (`thinking.type: "enabled"` plus `budget_tokens`) has deprecated status on Claude Opus 4.6 and on Claude Sonnet 4.6.

Write new code with adaptive thinking: leave out the budget, set the thinking type to `"adaptive"`, and choose an effort level to manage depth and cost. Existing code with a budget can be maintained until you migrate it. Migrating matters for later upgrades as well, because Claude 4.7 and later models answer extended thinking requests with a 400 error.